The server certificate of a Claude Enterprise MCP tunnel's proxy accounts for two of the causes behind `tls handshake failed` on every request. It may have expired, in which case the procedure titled "The server certificate expired or didn't renew" applies. If the certificate is your own, it may instead miss a requirement. Check it, then renew it with a certificate that passes. For a research preview tunnel, these fixes hold only from release 3.0.0 onward.